**Resuming a Claude Managed Agents session that ran out of budget**

Hitting the spend cap does not discard any work: the session's history and sandbox both remain, and it waits in the `idle` state. There are two ways forward. You can raise the cap, or you can clear it with `null`, which cannot be undone. Multiagent threads all draw on a single shared cap, and each run of a deployment receives a copy of the deployment's budget. Claude Managed Agents signals this pause with `stop_reason: budget_reached`.